**Troubleshooting the Cookbook's `VectorDB` and answer extraction**

These entries apply to the Python code in the Claude Cookbook's retrieval augmented generation (RAG) guide, published July 2, 2024. `VectorDB` is its custom class for storing and searching Voyage AI embeddings.

**`ValueError: No data loaded in the vector database.`**
The `search` method raises this when the database holds no embeddings. Call `db.load_data(...)` with your chunks before searching.

**A search returns fewer than `k` results.**
The signature is `search(query, k=5, similarity_threshold=0.75)`, and `k` is an upper limit. The method embeds the query with `voyage-2`, scores every chunk, walks the scores from highest to lowest, and keeps only those that meet the threshold:

```python
similarities = np.dot(self.embeddings, query_embedding)
top_indices = np.argsort(similarities)[::-1]
```

If just two chunks score 0.75 or more, you receive two results, each holding `metadata` and `similarity`.

**Edited documents do not show up in results.**
`load_data` is built to avoid embedding twice. It does nothing when embeddings and metadata are already in memory, and it loads `./data/{name}/vector_db.pkl` whenever that file exists. The data you passed is embedded only if both checks fail, so a new `VectorDB` instance with no pickle at its path is what triggers embedding.

**A repeated query makes no embedding call.**
This is expected. Query embeddings are kept in the `query_cache` dictionary, which is saved in the same pickle as the embeddings and metadata.

**`response.content[0]` is not the answer text.**
Current Claude models may put a thinking block at the start of a Messages API response. The guide, which generates answers with `claude-haiku-5-5`, collects only the text blocks:

```python
"".join(block.text for block in response.content if block.type == "text")
```